**Adding an OAuth scope that an MCP server asks for**

To obtain a scope that your pinned list lacks, put it in `oauth.scopes` first, because that list is what Claude Code requests when you authenticate to the MCP (Model Context Protocol) server. After the edit, restart Claude Code, run `/mcp`, and authenticate the server once more. The sign that a scope is missing is a tool call failing with a `needs additional permissions` message naming it, along with the server appearing in `/mcp` as needing authentication. That failure can occur when the server answers the call with a 403 `insufficient_scope`.